**Custom ripgrep configuration and `security unlock-keychain` in Claude Code 2.0.30**

Custom ripgrep configuration lost its support in Claude Code 2.0.30. Removing it resolved an issue in which Search returned no results and config discovery failed. The release also added a hint for macOS users who meet API key errors while their keychain is locked, suggesting that they run:

```bash
security unlock-keychain
```